Fetching financial market data without knowing an API is the purpose behind one connector in the Claude marketplace. A user does not choose an endpoint or fill in parameters by hand; an everyday English description of the needed data is enough. Endpoint selection and parameter building then happen automatically, and clean results come back. The listing that describes this way of working belongs to Twelve Data, a market data connector for Claude.